**Edit in place or start over?**

Whether a change to a stored credential is a simple edit or a rebuild depends on the field. In a Claude Managed Agents (beta) vault, where credentials for sessions are kept, a new secret value or a clearer label (`display_name`) goes in through an update. Pointing at a different MCP server, renaming the environment variable, using another token URL or switching OAuth clients each means archiving the credential and creating a fresh one. Those cases correspond to the immutable fields `mcp_server_url`, `secret_name`, `token_endpoint` and `client_id`.